**Q: If I start talking to Claude Haiku in voice mode and decide I'd rather use Opus, I have to end the conversation and start a new one, right?**

No, a restart isn't needed. Since the beta update that Anthropic announced on July 23, 2026, Claude's voice mode lets you change models in the middle of a conversation. You do it from the model picker, where the choices are Claude Opus, Claude Sonnet and Claude Haiku. The condition is your plan: Opus and Sonnet are offered only on paid plans, and the Free plan includes just Claude Haiku. A paid subscriber can therefore begin on Haiku and move to Opus partway through the same conversation.